**Q: Now that a newer Sonnet exists, has Claude Sonnet 5.5 been shut off? We tuned everything on it and never set effort or thinking ourselves.**

It's still served, as the previous Sonnet. With nothing set, Claude Sonnet 5.5 runs adaptive thinking by default at effort `high`. Its effort levels were recalibrated relative to Claude Sonnet 5, the model it succeeded.

Pricing matches Sonnet 5 at $2 input / $10 output per million tokens, except for cache reads, which are $0.10. It uses the same tokenizer as Sonnet 5 and offers 1M context with 128K max output. If you later move to Claude Sonnet 5.6, the current Sonnet, your unset effort will default to `medium` instead of `high`.